**The profile shows Unlinked on the User profiles page**

If a correct request gets 403 `user_profile_billing_not_authorized` and the customer's profile appears as **Unlinked**, their linked billing connection (Claude Platform OAuth, beta) has ended. A customer who never linked through this app, or linked only through your separate test app, reads `not_connected` instead. Both cases leave `bill_to: "self"`, which charges you, as the only way to bill until the customer links through this app. For the ended connection, `last_revoked_reason.type` states why, and the status value is `disconnected`.